A chief of staff at a retail chain has to put meetings on the calendar for the company's first AI trial. Team leads want frequent updates, executives want few, and she needs a schedule that serves both.

Anthropic's Enterprise AI Transformation Guide suggests considering a pilot review cadence, meaning a fixed rhythm of reviews, with three layers. First come regular stakeholder reviews, which turn raw metrics into actionable insights and draw on weekly dashboards. Second are monthly business reviews, which present trend analysis showing whether the pilot's trajectory will meet its success thresholds. Third are quarterly executive briefings, which synthesize findings into strategic recommendations. The guide offers this cadence as something to consider, as part of establishing measurement discipline. She could book weekly dashboards, monthly reviews and quarterly briefings accordingly.